Up to $25,000 a month in promotional credits, for two months in a row, is available for vulnerability scanning to Claude Enterprise organizations, and Enterprise bought through AWS Marketplace qualifies. A month here is counted from the organization's start date to that date in the next month, and any amount left over is not added to the following month. These credits, which end on December 31, 2026, are the launch offer for Claude Security (beta).